Reply text, tool arguments, thinking text and a thinking block's signature all travel through the same kind of event when a Claude Messages API response streams, but under different field names: `text`, `partial_json`, `thinking` and `signature`. The matching delta types are `text_delta`, `input_json_delta`, `thinking_delta` and `signature_delta`. The shared event is `content_block_delta`, whose `delta` carries the `type` and whose `index` names the content block being updated.